**Computer use (beta) and Capability access**

Computer use, a beta capability that lets Claude see the screen and use the apps the user allows, is treated differently by the two grant-everything options for Claude Enterprise custom roles. A role set to "All capabilities" includes computer use. A role set to "All generally available" doesn't include it, with one exception: it does if the role is left selected when you turn computer use on. The feature is rolling out to organizations gradually.